Short-lived API tokens minted from your own identity provider can replace hand-supplied static credentials when a tunnel stack calls the Tunnels API, and the stack then retrieves its tunnel token without your help. This works only if you have a registered OIDC issuer, a federation rule scoped `workspace:manage_tunnels`, and permission to manage federation rules, with Workload Identity Federation set up at tunnel creation. For MCP tunnels on Claude Platform (research preview; MCP is Model Context Protocol), this recommended method is called programmatic access.